**Why the debugging workflow needs CloudWatch permissions**

Appropriate AWS permissions for CloudWatch access are a setup requirement for automated debugging with Claude. The reason is that each daily run must answer one question, namely which errors have occurred in the past 24 hours, and the answer lives in CloudWatch logs. The workflow retrieves that one-day window through the AWS CLI, in the step named log analysis, before Claude processes the errors.